Whether a skill is meant for its author, a team or the wider community, building one involves structuring it, testing it, iterating on it and distributing it. A skill here is a set of instructions for Claude packaged as a folder. Anthropic addresses these steps in its "Complete Guide to Building Skills for Claude." Alongside technical requirements and best practices for structure, the guide presents patterns for both standalone skills and MCP-enhanced workflows, plus patterns the company has seen work well across different use cases.